**No automatic updates, no `/feedback`, or no error reports**

When terminal Claude Code stops updating itself and `/feedback` is unavailable, one possible cause is **Block nonessential telemetry**, an Enterprise Admin Console field that disables both. Error reports are governed separately: an administrator who wants none sent uses **Block essential telemetry**. The two fields sit together on the **Telemetry & updates** page of **Desktop 3P**.